**`settingSources: []` and `setting_sources=[]` in the Claude Agent SDK**

The `settingSources` option (TypeScript), spelled `setting_sources` in Python, skips user, project and local settings when it is given an empty list. It is one step in isolating tenants that share a container. It does not govern auto memory, stored at `~/.claude/projects/<project>/memory/`, which loads into the system prompt whatever this option holds. Pair the empty list with `CLAUDE_CODE_DISABLE_AUTO_MEMORY=1` in the `env` option.

```python
from claude_agent_sdk import ClaudeAgentOptions

options = ClaudeAgentOptions(
    setting_sources=[],
    env={"CLAUDE_CODE_DISABLE_AUTO_MEMORY": "1"},
)
```